Owner, Admin and Billing are the Console roles that can approve connecting a Claude Platform organization to a third-party platform for payment of Claude API usage. Each platform needs the customer's approval, and a single approval covers the entire organization, so the process is identical for solo developers and large teams. These rules apply to linked billing, a Claude Platform feature in beta.